Priya manages a small product team and has just come back from two weeks of leave. Her team tracks its work in Linear and keeps its notes in Notion, and she wants to catch up on what is different since she left without opening every item by hand.

Exporter.dev, a plugin listed in the Claude marketplace, covers this need. Its listing describes it in one sentence: "Search and read your Linear and Notion, and see what changed." That description names three things: searching, reading, and seeing what changed. It also names the two tools Priya's team uses, Linear and Notion.

For Priya, the third ability answers her main question about what is different, while searching and reading help her find and open the items that matter. The Exporter.dev listing is at https://claude.com/marketplace/plugins/exporter-dev.